An advisor thread in Claude Managed Agents (beta) is spawned by the platform for one consultation with the advisor model and terminates itself when that consultation completes. The platform also composes its input, so the session's event stream shows no `agent.tool_use` and no `agent.thread_message_sent` event for it. The typical order is:

1. `session.thread_created`
2. `session.thread_status_running`
3. `agent.thread_message_received` (the advice)
4. `session.thread_status_idle` with `stop_reason: end_turn`
5. `session.thread_status_terminated`

The advice can land after events 4 and 5. Amazon Bedrock doesn't offer advisors.